Analytics chat, Claude's Enterprise plan feature for plain-language usage questions, covers both adoption and spend. For active users and adoption, it reports daily, weekly, and monthly active users, how key metrics changed week over week, and whether stickiness is going up or down. For spend, it handles daily spend, spend by model, Claude compared with Claude Code, cost per active user, and what the organization will spend this month at the current rate.